**We use Claude Code only for writing code. Did PwC find it useful for anything else?**

Yes, mainly for analysis. PwC partner Ussama Baggili told Anthropic that PwC began with coding, which he called the obvious entry point. He then discovered that much of what Claude Code is really good at is analysis, meaning working through a problem before the coding part begins. In his words, "The early realization was that the analysis itself was the deliverable." The analysis could be taken and polished, and seeing this changed how he thought about who should be using Claude Code. Baggili described PwC's broader aim as getting people to think differently by treating Claude as a capable colleague.